**Does Can view hide comments on the Security posture page?**

*I plan to give a new hire Can view on the Security posture page in claude.ai. They'd only see comments written from now on, or some limited subset, correct?*

Neither limit exists. Role has no effect on which comments the page displays, so **Can view** and **Can manage** both show everything that an Owner sees. That covers comments saved by other members and comments that were saved before your new hire received access.

It also covers what the page labels "reasons". A reason is a comment on an accepted risk for an automatic control or an information-only control. Granting either setting gives the member access to all of these comments.